When a question about a chart involves computation, such as revenue divided by units sold, Claude occasionally ends up with an incorrect final answer because the arithmetic goes wrong. The Claude Cookbook reported this on March 3, 2024, in a recipe whose examples send a Carvana annual report PDF to `claude-sonnet-5-5` through the Claude API. The printed run answered about $19,455 per unit for 2016, but other samples of the same question could miss. The recipe's advice for avoiding such slips is to consider giving Claude a calculator tool.